**Rough replies are enough, within your sharing rules**

Polished answers aren't required when Claude interviews you about your research. A fast, unrefined response, spoken or typed, will do for each question as it arrives. What you should not do is say anything that your own data-sharing rules keep back from an AI. That guidance belongs to the interview exercise in Claude Academy's AI Fluency for Scientists (beta), in the lesson "Let Claude interview you."